**Q: One Anthropic Terraform config, three workspaces. Can I hop between them just by editing `workspace_id`?**

For most credentials, no. The credential determines which workspace the Anthropic Terraform provider acts in, and the `workspace_id` argument only verifies it. Edit the ID while the credential still acts in another workspace, and the provider stops with an error.

A single credential type behaves the way you want: a personal key or service account key that is scoped to the organization instead of to one workspace. With such a key, the provider acts in the workspace that `workspace_id` names. The key still has to be able to use that workspace; if it can't, the provider stops with an error there as well.